# How to handle a required update of the Claude Science desktop app

This procedure describes the standalone Claude Science desktop app, kept for reference: access ended on December 16, 2026 (January 8, 2027 for Enterprise), and Claude Science is now in Claude.

Anthropic may set a minimum supported version of the app, also called the floor. Admins have no setting for it, because Anthropic alone sets it.

1. **Recognize the situation.** A member whose installed version is below the floor sees the app ask them to update Claude Science. Claude doesn't reply until the member updates.

2. **Check the deployed configuration.** Open the `config.toml` that your device management tool deploys (`~/.claude-science/config.toml` on macOS and Linux, `%USERPROFILE%\.claude-science\config.toml` on Windows) and look for this setting:

   ```toml
   [update]
   auto_update = false
   ```

   It turns off the background check for updates. On a Mac where Claude Science opens in its own window, the key requires version 0.1.69 or later.

3. **Tell members what to do.** With the background check off, ask members to update from inside Claude Science whenever Anthropic raises the floor. The setting leaves that route open, since a member can still check for and install an update in the app.

4. **Don't plan on fetching a new installer.** The app is no longer offered for download. A mobile device management (MDM) or endpoint tool can push only the copies that your organization already has.